**When my stream drops I reconnect and start fresh from new events, ignoring history. Any downside in a Claude Managed Agents session with async tools?**

Yes: you would miss calls. Async tools in Claude Managed Agents (beta) let the agent keep working while calls are open, so it can make tool calls while your client is away. After reconnecting, answer those calls instead of skipping the earlier events. A custom tool call keeps waiting until it has a result.

Plan for this as routine, because a stream can drop and the server can end it with no error after several minutes with no event. Record each call's ID before you start it and its result before you send it, in storage that outlives your client, so that catching up doesn't run a call twice.